`MethodNotFoundError` (-32601) and `MissingRequiredClientCapabilityError` (-32021) divide capability failures between them in Model Context Protocol (MCP) specification version 2026-07-28. `MethodNotFoundError` covers the server's side: the client invoked a method gated behind a server capability that the server did not advertise. `MissingRequiredClientCapabilityError` covers the client's side: the request requires a client capability that the client did not declare. The two codes are not interchangeable.